Customers of a home-renovation chat assistant ask hard budgeting questions, and Claude thinks for a while before replying. The developer would like them to read what the assistant is weighing instead of watching three bouncing dots.

On the Claude API, the `display` field on the thinking configuration can stream a readable summary of the model's thinking, and that option suits a chat interface. It gives the customer something relevant to read ahead of the answer.

Timing depends on the model. On some Claude models the summary arrives only when thinking ends, so it fills none of the wait. The developer should turn the summary on with the model her assistant uses and measure the time until the customer first sees anything. She should record time to first text too, because a display setting can delay the answer itself. A summary that lands late leaves the dots on screen as before.